**What's the skeleton of a homemade driver for Claude's browser toolset? I keep picturing dozens of required methods.**

Anthropic's own worked example has five pieces. The browser toolset class, in beta in the Python and TypeScript SDKs, is a base class named `BetaAbstractBrowserToolset20260801`. The example subclass, `MyBrowser`, defines `navigate`, `screenshot`, `left_click`, `close`, and a state report describing the open tabs, which every driver needs. It also stores a `backend`, meaning a wrapper you write around a browser automation library such as Playwright. The Python version starts like this:

```python
from anthropic.tools.browser import BetaAbstractBrowserToolset20260801


class MyBrowser(BetaAbstractBrowserToolset20260801):
    def __init__(self, backend, **options):
        super().__init__(**options)
        self.backend = backend
```

Each action method then delegates to `self.backend`. Writing your own driver is an advanced case. If a provider's driver fits your setup, start there, since an agent built on one takes a few lines of code.